List Effective Spend Limits (`GET /v1/organizations/spend_limits/effective`), a Claude API endpoint for Claude Enterprise organizations only, organizes its results by member and period. Every (member, period) pair for which the member resolves a spend limit becomes one row. A member who resolves both a daily and a monthly limit therefore appears twice. Each row also carries a `source` field, which gives the scope that the spend limit was inherited from.